**Q: We drafted a memo a while back and have added interviews since. How does the employment-legal plugin work out what's new?**

When a memo already exists, the internal-investigation skill in Anthropic's employment-legal plugin tells Claude to read both the memo and the investigation log, then compare each entry's `date_logged` value with the memo's last-updated date. That identifies the entries added since the last draft. Claude is then to report the number of new entries and any new issues, new conflicts and resolved gaps. The report also lists what needs updating: which factual findings are affected, any new credibility-relevant entries, any conclusions that should be revisited, and how many new chronology entries go into Appendix A.